**How do I get Claude's photo button into Control Center? My iPhone still has a Home button.**

The control is "Analyze Photo with Claude", which sends images to Claude for analysis. It's part of Claude for iOS and needs iOS 18 or above.

1. Open Control Center. With a Home button, swipe up from the bottom. On iPhones with Face ID, swipe down from the top-right corner.
2. Tap the Add button (plus sign) at the top left.
3. Tap "Add a Control" at the bottom of the screen to open the controls gallery.
4. Find "Analyze Photo with Claude" and tap it.
5. Drag the control to another position if you prefer.
6. Close Control Center by swiping up from the bottom center of the screen.